**Where the workspace ID goes when creating a vault on Google Cloud**

With a Google Cloud project and an access token from `gcloud auth application-default print-access-token`, a developer can create a credential vault for agents in the Managed Agents beta. The workspace ID is placed in the URL path, after `workspaces/`, and the path ends in `invoke/v1/vaults`.

```bash
curl https://claude.googleapis.com/v1/projects/$ANTHROPIC_GOOGLE_CLOUD_PROJECT/locations/global/workspaces/$ANTHROPIC_GOOGLE_CLOUD_WORKSPACE_ID/invoke/v1/vaults \
    -H 'Content-Type: application/json' \
    -H 'anthropic-version: 2026-10-21' \
    -H 'anthropic-beta: managed-agents-2026-04-01' \
    -H "Authorization: Bearer $(gcloud auth application-default print-access-token)" \
    -d '{"display_name": "Example vault", "metadata": {"environment": "production"}}'
```

The request shown is Claude's Create a Vault endpoint as offered on Google Cloud (Anthropic managed).